The roll-forward skill of the month-end-closer plugin in anthropics/financial-services tells Claude to tie every activity line of its schedule, such as accruals booked or payments, to a general ledger (GL) query. Each query has three parts: account, date range and journal-source filter. Claude is to run it through the internal-gl MCP, the connector the skill names for these ledger queries, and then cite the query.